# Organization-wide plugins in Claude Code: the basic model

An administrator who wants every developer to work with the same Claude Code plugins does so through managed settings, the policy file or server-delivered policy that each machine in the organization reads. Managed settings determine which plugins Claude Code installs and which it allows. Most of the organization-level plugin controls work only when they are placed there.

Plugins are installed from marketplaces. A marketplace is a catalog of plugins, and Claude Code can fetch one from a git repository, from a URL, or from a local path. Registration comes first: once a machine has a marketplace registered, Claude Code on that machine is able to install plugins listed in it.

A fleet-wide rollout uses two settings keys as a pair. `extraKnownMarketplaces` performs the registration on each machine, and `enabledPlugins` lists which of the marketplace's plugins to install and turn on.

When a policy containing both keys arrives on a machine, Claude Code registers the marketplace and installs the named plugins by the user's next session at the latest. The plugins then appear when the user opens `/plugin`. A user may try to disable one at their own scope, but it continues to load, since managed settings outrank all other scopes.

A separate route also brings plugins into Claude Code. On claude.ai, the plugins page in **Organization settings** lets an administrator turn plugins on for members' claude.ai accounts. Those plugins arrive in Claude Code as synced plugins.